**Plan: start Claude Managed Agents sessions uncapped and attach a budget later to any that get expensive. Workable?**

That plan fails, because a budget can't be attached afterward. In Claude Managed Agents (beta), a session update accepts a non-null `budget` only when the session has a budget at that moment. A session created without one stays without one for its whole life, and a session whose budget was removed with `"budget": null` can't have it restored. Reverse the approach: give each session a budget at creation, then adjust its cap, `max_list_cost` (in cents, so "500" is $5), as you learn more. The cap can move up or down, provided the new value is strictly greater than the list cost already consumed.